# Design note: a deployment script that updates Bedrock agents

A script that pushes configuration to Claude Managed Agents agents on Amazon Bedrock, through the beta Update Agent endpoint, benefits from four design rules.

**Retrieve first, then send `version`.** Several people or jobs may edit the same agent. The script takes the current version, a number of at least 1, from a retrieve or create response and includes it in the update. If the server's version no longer matches, the request fails instead of overwriting someone else's change. An explicit force mode can omit `version` or send null, which applies the update unconditionally.

**Build `mcp_servers` and `tools` together.** Both lists are full replacements, so the script assembles complete arrays rather than additions. They are also linked: every MCP server must be referenced by an `mcp_toolset` in the tools that the agent ends up with, and unreferenced servers are rejected. In a response, the link looks like this:

```json
{"mcp_server_name": "example-mcp", "type": "mcp_toolset"}
```

The fragment shows two fields of the toolset that points to the server named `example-mcp`. Either list is cleared by an empty array or null.

**Check limits locally.** An agent takes at most 20 MCP servers, whose names must be unique, and at most 256 tool configurations. The script also refuses any `configs` entry naming `web_fetch` or `web_search`, because Amazon Bedrock supports neither and returns a 400 error.

**Validate the model string.** A 400 error also follows from a bare Claude model name (`claude-sonnet-5-5`), from an ID lacking a geography prefix (`anthropic.claude-sonnet-5-5`) and from an inference profile ARN. The script catches those three forms before sending and expects an inference profile ID such as `us.anthropic.claude-sonnet-5-5`.